**What shape is the response when listing RBAC group members?**

*Question:* I'm writing a parser before I've made my first request. Does the Claude API return a bare array of RBAC group members, or is it wrapped in something?

*Answer:* It is wrapped in an object. The response of the beta List RBAC Group Members endpoint (`GET /v1/organizations/rbac_groups/{rbac_group_id}/members`) has three top-level fields:

- `data`: an array of `BetaRBACGroupMember` items, which are the members themselves.
- `has_more`: a boolean that says whether more results exist in the requested page direction.
- `next_page`: a string or null, holding the token for the following page.

Your parser should read members from `data` and allow `next_page` to be null. The RBAC Groups API is restricted to Claude Enterprise organizations.